**Troubleshooting: long-running Claude Code work that seems to stop early**

Each entry below describes behavior introduced in Claude Code 2.1.246 (August 25, 2026). Run `claude --version` before applying them, since earlier versions behaved differently.

**Symptom: `/goal` check-ins ended while background work was still running.**
Cause: 2.1.246 capped the check-ins that an idle session starts on long-running background work at three per goal.
Fix: send a message in the session. Your next message allows three more check-ins.

**Symptom: a subagent's result is marked as partial.**
Cause: the subagent reached its `maxTurns` limit and stopped. Before this release, such a subagent appeared to have finished. From 2.1.246, its output came back labeled as partial, along with a hint about how to continue.
Fix: continue the subagent through `SendMessage`, as the hint says, and do not treat the partial output as the final result.

**Symptom: a non-interactive run ends with an error after the response is cut off mid-stream.**
Cause: on versions before 2.1.246, a server error, a lost connection or a stall during streaming ended the run with an error.
Fix: update Claude Code.

```
claude update
```

Version 2.1.246 made non-interactive sessions continue the interrupted response automatically. The change covered three kinds of session: those started with `-p`, SDK sessions and cloud sessions. It applied to the three causes named above, namely server error, connection loss and stall.